A theater company's developer wants safeguards on the internal rehearsal-scheduling bot and starts looking for a switch on the workspaces that the team already uses, including the default one.

Enterprise Frontier Safeguards (EFS), in beta on Claude Models on Google Cloud (Anthropic managed), calls for a new workspace even when others exist, and the Default Workspace can't use it. Create one at platform.claude.com/settings/workspaces. If the creation flow has a selectable **Enterprise Frontier Safeguards** card, EFS can be turned on right there. Select the card, choose your bucket under both **Sealed Safety Data storage** and **Safety Case and Transcript storage**, and add a customer-managed key if you use one. Treat the bucket's tie to the organization as permanent; attaching a key is permanent too. Send the workspace no requests until the setup check.